**Got a working example of a `confirm` function for the TypeScript computer toolset? I want a human asked only when keys get pressed.**

This pattern for the Anthropic TypeScript SDK's beta computer toolset (`computer_toolset_20260801`) does that:

```ts
import type { BetaComputerConfirmContext } from '@anthropic-ai/sdk/helpers/beta/toolsets';

export async function confirm(ctx: BetaComputerConfirmContext): Promise<boolean> {
  const pressesKeys = 'text' in ctx.input && !!ctx.input.text;
  if (!['type', 'key', 'hold_key'].includes(ctx.member) && !pressesKeys) return true;
  const escape = (ch: string) => `\\u{${ch.codePointAt(0)!.toString(16)}}`;
  return askUser(`Allow ${ctx.member}?\n${JSON.stringify(ctx.input, null, 2).replace(/[^\n -~]/gu, escape)}`);
}
```

`ctx.member` is the tool's name, and `askUser` is your own prompt. The function returns `true` at once unless the tool is `type`, `key` or `hold_key`, or the input has non-empty `text`, which a click, scroll or drag can use to press any key. Otherwise a person sees the tool and its input, with matched characters turned into `\u{hex}` code points. Plain clicks pass unasked, so add approval for them if desktop applications can send, pay or delete.